Tearing down both a session and its environment in Claude Managed Agents (beta) takes two requests, one per object. The environment request has a condition attached: no session may still reference the environment. A Go program built on the Anthropic Go SDK removes the session with `client.Beta.Sessions.Delete` and, separately, the environment with `client.Beta.Environments.Delete`.

```go
if _, err := client.Beta.Sessions.Delete(ctx, session.ID, anthropic.BetaSessionDeleteParams{}); err != nil {
    panic(err)
}
// Separate call, only if no sessions reference the environment
if _, err := client.Beta.Environments.Delete(ctx, environment.ID, anthropic.BetaEnvironmentDeleteParams{}); err != nil {
    panic(err)
}
```